**Batching requests to Claude**

Batching means grouping multiple related tasks or questions into a single message to Claude, and it makes better use of a plan's usage limits. A set of math problems is the standard example: all of the problems go into one message, in place of a separate message for each problem. The practice applies to requests that are similar or related to each other, and it reduces the number of messages that the work takes.